**Not reviewed** is the skill scanning result in Claude Desktop on third-party (3P) for a scan that produced no result. Example causes are an error from the inference provider or a user who is over their token limit. The saved version of the skill or plugin can't be used. After the cause is fixed, the user can click **Retry** on the page of the skill or plugin. In Claude Desktop 20.12914.0 or later, the app also repeats the scan by itself when the user opens the list of skills or plugins, after a wait that grows from 10 minutes to a day.